Before writing any code, the developer of a wedding-planning assistant lists what it must do with files: store vendor contracts, let Claude read them, hand back seating charts that Claude produces, and clear out finished events. Claude Platform's Files API covers all four jobs.

- **Upload** puts a contract in Anthropic's secure storage and returns a unique `file_id`.
- **Reference** passes that `file_id` in a Messages request, so the contract isn't sent again.
- **Download** fetches files created by skills or the code execution tool, such as a generated chart.
- **Manage** offers list, retrieve, and delete operations for housekeeping.

One limit affects the design. Contracts that the app uploads itself come back with `downloadable` set to `false`, so downloading applies only to what skills or the code execution tool create.